Hana, a solo developer making a personal finance helper that works in the background, has decided to store its memory as files. She is unsure how to lay out the folder and which files to read every time.

Anthropic's guide "Building always-on agents" shows one example memory setup as a directory of files:

```
instructions.md
index.md
reported.md
notes/
progress/
```

The three files `instructions.md`, `index.md`, and `reported.md` are loaded at the start of every run, a run being one period of work between stretches of sleep. The `notes/` and `progress/` folders are read only when needed. The agent writes to memory during the run. The guide presents this layout as one example setup, and Hana can map the directory to durable storage, usually a database or an object store, so that memories outlive the worker that starts the runs.